The Claude API's client tool error reads:

```text
`tool_use` ids were found without `tool_result` blocks immediately after: toolu_01PjgRJLbXrXEMZwDNYLnBqk. Each `tool_use` block must have a corresponding `tool_result` block in the next message.
```

In a turn that mixes a server tool (run by Anthropic) with client tools (run by your code), three faults in the follow-up user message trigger it: content placed before the results, results for only some of the client `tool_use` IDs, or no `tool_result` blocks at all. This failure occurs earlier than the error about an unresolved server tool call.